The migration project is over, and Oliver, the organization Owner at a publishing house, wants Claude out of the AWS account. He wonders whether he must also close the long-running Slack threads that used it.

He doesn't. To disconnect an AWS role from Claude Tag, he opens **Federated agent access** under **Claude Tag** in the admin settings, finds the role's row in the **Cloud roles** table, clicks **Remove**, and confirms with **Remove role**. Claude stops using the role within about a minute, in existing threads as well as new ones, and the connection is removed from its access bundle.

One exception remains: credentials from an earlier sign-in stay valid in AWS until they expire, within 1 hour. To end them sooner, Oliver waits about a minute for the removal to take effect, then uses the role's **Revoke active sessions** option in IAM, which affects everyone who uses that role.